Claude Tag setup starts with pairing: an organization on a Team or Enterprise plan links its Slack workspace to its Claude organization. An Owner in the Claude organization runs this setup. Once that is done, end users have nothing to install. They hand Claude a task by mentioning `@Claude` in any Slack channel that Claude is in.